A ski resort's information kiosk shows answers that stop after a few words, such as "Lift hours:". The code displays only the first item of the reply from `claude-opus-5-6`.

When the Claude Messages API cites `search_result` blocks (your own content, sent with citations enabled), the assistant `content` is a series of text blocks. Headings and lead-ins arrive in blocks with no `citations` field. Blocks that draw on a search result carry a `citations` array of `search_result_location` objects:

```json
{
  "role": "assistant",
  "content": [
    {"type": "text", "text": "**Lift hours:** "},
    {
      "type": "text",
      "text": "Lifts run from 9 am to 4 pm.",
      "citations": [
        {
          "type": "search_result_location",
          "cited_text": "Lifts run from 9 am to 4 pm daily.",
          "source": "https://example.com/lifts",
          "title": "Lift Schedule",
          "search_result_index": 0,
          "start_block_index": 0,
          "end_block_index": 1
        }
      ]
    }
  ]
}
```

The kiosk should render every text block in order and add a reference, using `source` and `title`, only where a block has citations. `title` can be a string or null.